**Starting up the Zoom SDK in a Windows app**

Five settings are filled in before the SDK is started in the Windows example of the Zoom plugin, found in Anthropic's `knowledge-work-plugins` repository. The web domain (`strWebDomain`) and support URL (`strSupportUrl`) each get `L"https://zoom.us"`. The language (`emLanguageID`) is `LANGUAGE_English`, while `enableLogByDefault` and `enableGenerateDump` are switched to `true`. Startup counts as failed unless the call returns `SDKERR_SUCCESS`. The structure carrying the settings is an `InitParam`, here named `initParam`, and the call that receives it is `InitSDK`:

```cpp
SDKError err = InitSDK(initParam);
if (err != SDKERR_SUCCESS) {
    std::cerr << "ERROR: InitSDK failed: " << err << std::endl;
    return false;
}
```